**Q: Why no `CLAUDE_CODE_DISABLE_NONESSENTIAL_TRAFFIC` in Claude Code's HIPAA settings example? Seems like an obvious one to include.**

The README for the example in the anthropics/claude-code repository notes that `settings-hipaa.json` doesn't set that variable and gives two reasons. It turns off the auto-updater, and it leaves WebFetch on.

The example handles outbound features through other settings. Its `permissions` block denies WebFetch along with other tools that send content off the computer, and its `env` block turns off error reports, `/feedback`, the feedback survey and `/install-github-app`.